**The 400 names `tools`, but which line of our code is responsible?**

*Claude API, Claude Mythos 5.1. A thinking block was rejected as "bound to a different conversation," and the message points at `tools`. Several modules touch them.*

You already have half of the first step toward an append-only integration, one that adds to the end of a conversation without altering earlier content. The error can name what changed before the thinking block and broke the prefix check. To locate where your code makes that change, update Claude Code:

```text
claude update
```

Then, in Claude Code inside your code's repository, run:

```text
/claude-api preserved-thinking-migration
```

Searching by hand is also an option. After you find the change, stop making it, or new conversations can get the same error.